# Decision Guide: Can Your Organization Read Organization Webhook Endpoints?

In the Claude API, an organization webhook endpoint is one whose owner is the organization rather than any of its workspaces; the API models it as `BetaOrganizationWebhookEndpoint`. These questions settle whether the beta operation `GET /v1/organizations/webhooks/{webhook_endpoint_id}` suits your situation.

**Is the endpoint owned at the organization level?** This operation returns endpoints that belong to the organization, so it fits when that is the kind you need to inspect.

**Does your organization have HIPAA readiness enabled?** If so, stop here. The feature, which is in beta, is not offered to such organizations.

**Has Anthropic turned the feature on for you?** Enablement is per organization and is done by Anthropic. Until yours is on, expect `404` from these requests. Each request also needs `anthropic-beta: webhooks-2026-10-07`.

**Does the response hold what you need?** The example `200` body includes the following:

| Field | Example value |
|---|---|
| `id`, `name`, `description`, `url`, `disabled_reason` | placeholder strings |
| `enabled_events` | an array holding `"external_key.failed"` |
| `state` | `"disabled"` |
| `created_at`, `updated_at` | `"2019-12-27T18:11:19.117Z"` |

An administrator who wants to see an endpoint's URL, its list of enabled event names, its state, or when it was created and updated will find a field for each in the returned object.